"In the time it takes to walk to a conference room" is how long counsel should need to get a clean read on a single matter, according to one skill in Anthropic's claude-for-legal repository. In that span the lawyer should learn where the matter stands, what has changed, what comes next and what deserves reconsideration. This is the stated purpose of the `matter-briefing` skill in the litigation-legal plugin.